**My `envHelper` script sometimes has no variables to set, so it exits without printing anything. Now the MCP server won't start in Claude Desktop on 3P. Why?**

Empty output counts as a failure. `envHelper` is the script that supplies environment variables as JSON to a `stdio` (local command) entry in `managedMcpServers`, and whenever that script fails, Claude Desktop on 3P does not start the local server. A script with nothing to set has to print `{}`.

A value that comes back empty is the opposite case, and there the script should fail on purpose:

```sh
#!/bin/sh
token=$(cat "$HOME/.my-token")
[ -n "$token" ] || exit 1
printf '{"API_TOKEN":"%s"}\n' "$token"
```